"Outbound-only", as applied to MCP tunnels on Claude Platform (research preview), describes the connection and not the requests carried over it. The cloudflared connector dials from your network to the tunnel edge, Cloudflare's edge servers, so your firewall sees only egress on port 7844 and no inbound port is opened. After that connection is established, MCP requests move in the opposite direction, from Anthropic toward your network.